**Configuration scopes in Claude Code**

Claude Code supports configuration at four scopes: per codebase, per subfolder, per user, and through enterprise-wide policies. A codebase scope covers one project, a subfolder scope covers part of a project, a user scope belongs to one person, and enterprise-wide policies apply across an organization. Customization at any of these levels is optional, because Claude Code is designed to work well on a stock install.